The Nansen plugin for Claude can analyze a crypto wallet in several respects. It shows the full portfolio, including DeFi (decentralized finance) and perp (perpetual futures) positions. It reports PnL, or profit and loss, both realized and unrealized. It also identifies the wallet's top counterparties and related addresses, with first funders and deployers given as examples in the plugin's marketplace listing.